Someone who built up conversations and projects on Claude for Government Web can bring copies of them to the desktop app, with one exception: projects shared by other people stay out of the transfer. Before starting, the user should update Claude Desktop and make sure its work email matches the one from the web app. The feature that does this is Claude Desktop's import, and copying is all it does.